**Finding the documented answer first**

When an engineer puts a question to an "Ask the Company" agent built in Claude Cowork, the answer may already be written down in the wiki or a runbook. To let Claude look for that documented answer first, connect Confluence. The connector to add for this is the Atlassian connector, which provides access to Jira as well as Confluence.